**`--add-dir` in Claude Code's bare mode**

`--add-dir` names an additional directory for a Claude Code session, and bare mode (`--bare`) treats that directory as a special case. Although bare mode normally skips auto-discovery of skills, it does load them from the added directory's `.claude/skills/` folder. The exception stops there: the directory's `.claude/commands/` and `.claude/agents/` folders remain skipped. Claude also isn't given the list of available skills in bare mode, including the ones from the added directory.